# Worked example: tracing user text in a Claude Desktop on 3P export

An administrator exports telemetry from Claude Desktop on third-party (3P) to the company's OpenTelemetry collector. Content capture (`otlpContentCapture`) is off, skill scanning is on, and the devices run Claude Desktop 20.10192.0. While browsing the data, the administrator finds sentences that people wrote and wants to know where they came from.

**Step 1: set the baseline.** The default export holds session metadata (event names, durations, token counts, result counts, errors) and the signed-in user's identity, with no message content. Nothing about incognito chats is exported. A project ID isn't expected on these devices, because it requires Claude Desktop 20.12914.0 or later.

**Step 2: sort the text by record.** Some sentences sit in `custom3p_skill_scan_completed` records, which the export carries when skill scanning is turned on. Others sit in `custom3p_plugin_scan_completed` records for uploaded plugins, which Claude Desktop 20.10192.0 or later adds. A scan record's summary can quote the skill or plugin, even with content capture off. The remaining sentences are comments that users typed when rating a reply, in `custom3p_reply_rated` records. Both kinds are expected behavior.

**Step 3: decide about ratings.** The team doesn't read the ratings, so the administrator removes the **Good response** and **Bad response** buttons. There are two ways to do it:

- Set `rateChatsEnabled` to `false`. This needs Claude Desktop 20.10192.0 or later, and devices should be updated first, since an earlier version doesn't recognize the key.
- Set `otlpDesktopLogLevel` to `off`. This works in any version, but it stops all of the desktop application's own events too.

The devices already meet the version requirement and the team wants the desktop events, so the administrator chooses `rateChatsEnabled`.